**Q: Where do humans stay in the loop with the Code Modernization plugin?**

A person decides at six points, and this Claude Code plugin never decides them for you:

1. The answers to the five questions asked in preflight, the step that checks whether the environment is ready.
2. The extracted business rules that look wrong, which a person confirms or corrects in `review`.
3. Approving the brief, the phased plan that must be approved before anything is built.
4. Accepting any difference between old and new behavior that the proof finds.
5. Signing the proof.
6. Applying the security patch that comes from the scan of the legacy system.